The pilot of a hotel-concierge chatbot has ended, the stack is gone, and the attempt to wipe the leftover bucket stops with old file versions still inside. This is how a customer-held Amazon S3 bucket for Claude Platform's Enterprise Frontier Safeguards (EFS) is built to behave. The CloudFormation resource `RetentionBucketPolicy` is declared with `DeletionPolicy: RetainExceptOnCreate` and `UpdateReplacePolicy: Retain`, so deleting the stack leaves the policy in force, along with the bucket, its lifecycle rules and the key. One statement in that policy blocks the wipe:

```yaml
- Sid: NobodyHardDeletesSlabVersions
  Effect: Deny
  Principal: "*"
  Action: s3:DeleteObjectVersion
  Resource:
    - Fn::Sub: "${RetentionBucket.Arn}/slab/*"
    - Fn::Sub: "${RetentionBucket.Arn}/safeguards-data/slab/*"
```

While it stands, no request can permanently delete a version in those two folders. The owner removes this statement from the bucket policy first and empties the bucket afterwards. Retained data stays until the owner deletes it.